# Worked example: same text, different outcome under a sample community policy

This exercise applies two clauses of the Northwind Media "Community Content Policy" by hand. That document is plain-English example data about a sample company, not a real or Anthropic policy. It ships with the content moderation recipe in Anthropic's claude-cookbooks repository on GitHub, in the file `capabilities/content_moderation/data/ugc/policies.md`, as the sample policy for user-generated content.

The two clauses read:

> 1.2 Profanity is removed in news comments; in forums it is flagged for moderator review instead.

> 3.2 Links posted by new accounts are flagged for review before publication.

**Case A.** A user writes a sentence containing a swear word beneath a news article. Clause 1.2 applies, the location is a news comment, and the outcome is removal.

**Case B.** The identical sentence appears in a forum thread. Clause 1.2 applies again, but this time the post is flagged so that a moderator can review it. Only the location changed between the two cases.

**Case C.** A new account submits a post with a link in it. Under clause 3.2 the link is flagged, and the review comes before publication.

**Case D.** An account that is not new posts the same link. Clause 3.2 names only new accounts, so it does not apply. Other clauses still could: 3.1 says "Primarily promotional content is removed."

Deciding these cases takes information beyond the submitted text, namely the place of posting for 1.2 and the account's newness for 3.2. The outcomes themselves come from a set of two. Across all four headings of the Northwind Media policy (Conduct, Privacy, Spam and promotion, and Reviews), each numbered clause calls for either removing the content or flagging it for review.